A CLAUDE.md file is a markdown file of persistent instructions that Claude Code reads at the start of every session. Claude treats its contents as context, not as enforced configuration, so the wording affects how reliably an instruction is followed. The guideline is to make each line concrete enough to verify:

- Write "Use 2-space indentation" rather than "Format code properly".
- Write "Run `npm test` before committing" rather than "Test your changes".
- Write "API handlers live in `src/api/handlers/`" rather than "Keep files organized".